Compare two counters in a retry's `usage` to see what a Claude refusal's token bought you. `cache_creation_input_tokens` drops by the credited amount, and `cache_read_input_tokens` rises by it. The credited amount is limited to what was read from the prompt cache, so uncached input and output tokens receive no discount. That shift from the cache-write counter to the cache-read counter is the visible effect of a redeemed fallback credit, the Messages API beta for retrying refused requests on another model.